# Claude in Chrome: rollout timeline

Claude in Chrome is Anthropic's Chrome extension through which a user instructs Claude to take actions on their behalf inside the browser. It reached users in stages.

**August 25, 2025: pilot.** Anthropic announced controlled testing with 1,000 Max plan users, admitted from a waitlist. It wanted real-world feedback from trusted partners on uses, shortcomings and safety issues, in order to build robust classifiers and teach future models to avoid undesirable behaviors. Wider availability would wait, Anthropic said, until it had expanded the universe of attacks it considered and learned how to bring prompt injection success rates much closer to zero. Prompt injection means hidden instructions that trick an AI into harmful actions.

**November 24, 2025: beta for all Max subscribers.** Three months of testing preceded this step. Scheduled tasks, multi-tab workflows and smarter navigation on everyday sites had shipped since the research preview.

**December 18, 2025: all paid plans.** Pro, Team and Enterprise were added. Admins on Team and Enterprise can enable or disable the extension org-wide and configure site allowlists and blocklists. Anthropic also announced that it had shipped what it called its most requested feature, a Claude Code integration: users build in the terminal, verify in the browser, and debug with Claude reading console errors and DOM state (the page's Document Object Model) directly.

**Undated update: general availability.** Anthropic's announcement now states that Claude in Chrome is generally available.

One naming detail affects the earlier entries. According to an editor's note on the announcement, its mentions of Max from before October 30, 2026 include what are now the Max and Ultra plans.